`customerKey` and `recordingToken` are the two parameters that the Zoom plugin's `zoom-meeting-sdk-web-client-view` skill lists as optional for `ZoomMtg.join()` in the Zoom Meeting SDK Web Client View. `customerKey` is a string holding a custom ID of at most 36 characters. `recordingToken`, also a string, gives local recording permission. The skill advises including optional fields in the join options only when they have real values.

```javascript
if (customerKey) joinPayload.customerKey = customerKey;
if (recordingToken) joinPayload.recordingToken = recordingToken;

ZoomMtg.join(joinPayload);
```